A recipe-site editor's tool asks Claude two unrelated questions in a row, and its code creates a fresh browser object for each. The developer did this out of caution, believing the first one was used up when Claude finished.

It isn't. With the SDK browser toolset (beta, Python and TypeScript), the tool runner leaves the toolset open after a run, so a single driver instance, the object operating the browser, can serve several runs. The developer closes it after the last one. In Python, with a made-up provider standing in for a real one:

```python
from anthropic import Anthropic
from example_browser_provider import ExampleBrowser  # made-up provider

client = Anthropic()
tasks = [
    "Open example.com and tell me its heading.",
    "Open example.com and summarize the page.",
]
with ExampleBrowser() as browser:
    for task in tasks:
        runner = client.beta.messages.tool_runner(
            model="claude-opus-5-6",
            max_tokens=1024,
            tools=[browser],
            messages=[{"role": "user", "content": task}],
        )
        for message in runner:
            print(message)
```